The head of a help desk at a software reseller is preparing a briefing on whether support staff elsewhere hand work to AI agents, and her colleague who runs team meetings asks the same about call notes. Both questions touch small categories in Anthropic's study of Claude Cowork, the product that brings Claude Code's agentic capabilities into a chat interface. Among sessions sampled from May 11 to 31, 2026, customer support accounted for 0.8%, and meeting and conversation intelligence accounted for 1.8%. For scale, the largest category, business process and operations, stood at 33.4%. In the briefing, the two small figures belong with a note that they are shares of Anthropic's sampled sessions, classified by the kind of work done and not by who did it.